**A successful response is not HIPAA coverage**

Suppose a developer in a HIPAA-enabled organization tests a Claude API feature and gets a normal response with no refusal. That result says only that the request went through, and the feature may still be outside the signed Business Associate Agreement (BAA). What the BAA covers has to be checked ahead of time, before any protected health information (PHI) is sent. The signal whose absence can mislead here is the 400 `invalid_request_error` that names features unavailable to HIPAA-configured organizations.